**Q: When the lead spawns subagents, it's stuck until they return, like a normal function call, right?**

It isn't blocked. In the async subagents pattern of the Claude Cookbook's async multi-agent orchestration recipe (Anthropic Python SDK with `asyncio`), the lead agent creates helper agents through a custom tool named `create_subagents`. That call returns immediately, and the helpers run concurrently in the background, in parallel with the lead. The tool definition tells the model so:

```python
{
    "name": "create_subagents",
    "description": "Spawn helper subagents. Returns immediately — helpers run concurrently in the "
    "background in parallel with you. Each gets base_instruction, optionally + "
    "per_subagent_instructions[i].",
    "input_schema": {
        "type": "object",
        "properties": {
            "base_instruction": {"type": "string"},
            "per_subagent_instructions": {
                "type": "array",
                "items": {"type": "string"},
                "maxItems": 10,
            },
        },
        "required": ["base_instruction"],
    },
}
```

Only the `base_instruction` string is required. The `per_subagent_instructions` array of strings is optional and is capped at 10 entries by `maxItems`.